**Which Claude Desktop setup failure calls for waiting a minute**

One kind of SSH setup failure in Claude Desktop has a fix that needs no configuration change: pause for a minute and retry. Setup failures come after a successful SSH login, when Desktop can't get Claude Code copied to or running on the remote machine, with messages such as `Claude Code won’t start on <host>`. Look at the square brackets in the message. The wait-and-retry step applies when they hold the code `[CLI_UNRESPONSIVE]`.